**I'm fairly new to the Claude PHP SDK. The tool runner executes my tools automatically, which is great, but sometimes I want to look at a call and refuse it. How?**

Use `pushMessages` to take over the turn. The PHP tool runner (beta) hands you the assistant message before executing tools, so you can answer the calls yourself:

```php
$runner->pushMessages(
    ['role' => 'assistant', 'content' => $message->content],
    ['role' => 'user', 'content' => $toolResults]
);
```

`$message` is the assistant message from the current iteration, and `$toolResults` holds the results that you wrote. The functions are skipped only when `$toolResults` has a `tool_result` for each call in that message. If you push the assistant turn alone, the runner goes ahead and runs the tools.